**Q: I want a readiness check in front of a web video session, plus a backend that collects the reports. I believe the Zoom plugin's probe-sdk skill pairs with other skills for both. Correct?**

Correct. The probe-sdk skill, the Zoom Probe SDK reference in the Zoom plugin for Claude, defines three chains with other skills in the plugin. For a video session readiness gate, it chains with the video-sdk web skill. For a telemetry or report ingestion backend, it chains with the rivet-sdk and rest-api skills together. The third chain covers meetings: a meeting pre-join gate uses the meeting-sdk web skill.